# Code review: a connector summary built on Get Connector Usage

The Python below processes parsed rows from the Claude API endpoint `GET /v1/organizations/analytics/connectors`, which serves Claude Enterprise organizations and needs the `read:analytics` scope.

```python
summary = {}
for row in body["data"]:
    key = row["connector_display_name"]
    summary[key] = {
        "authed_users": (row["managed_auth_distinct_user_count"] or 0)
                      + (row["individual_auth_distinct_user_count"] or 0),
        "writes": row["write_call_count"] or 0,
    }
```

**The key is wrong.** `connector_display_name` exists to label rows whose `connector_name` is an opaque id, and it is resolved at request time from the organization's connectors, removed ones included. It is null when the name is already readable, when the id cannot be resolved, or when resolution is not enabled for the organization, so many rows would overwrite each other under `None`. Display names can also repeat, and one connector's claude.ai usage may occupy its own row with a readable name. Use `connector_name`, the stable key for sorting and pagination. Looking a connector up by display name still works through `filter[]=connector_name:{value}`.

**The sum is not a headcount.** The managed-credential and individual-credential counts are independent. Someone whose requests used both credential kinds that day appears in both, and someone whose requests used no stored credential appears in neither.

**`or 0` hides a null.** `write_call_count`, like `read_call_count` and `unclassified_call_count`, is null, never 0, when the read/write split is not enabled for the organization or the day predates 2026-05-29. When totalling several days, add the daily values, but report null if the window reaches back before 2026-05-29. Rollup mode (`starting_date`/`ending_date`) applies both rules on the server.

```python
summary = {}
for row in body["data"]:
    summary[row["connector_name"]] = {
        "label": row["connector_display_name"] or row["connector_name"],
        "managed_users": row["managed_auth_distinct_user_count"],
        "individual_users": row["individual_auth_distinct_user_count"],
        "writes": row["write_call_count"],
    }
```